**Interpreting what a Rate Limits API response leaves out**

Claude Platform's Rate Limits API has two list endpoints, one for the organization and one for a workspace. Something can be absent from their responses for several reasons, and each reason calls for a different conclusion.

*A group is absent from the default workspace list.* That endpoint reports overrides, meaning values stored for the workspace itself. A group with no override isn't shown, and the workspace is held to the organization-level limit for it. Absence here never means "unlimited." The inherited value is visible on the organization endpoint, or on the workspace endpoint once `include_inherited=true` is added.

*A group is absent even with `include_inherited=true`.* Only two explanations remain. Either the group doesn't apply to this workspace, or the organization has no limit configured for it. A model group applies when the workspace can access at least one of its models.

*The whole `data` list is empty after filtering.* The `group_type` filter accepts `token_count`, `files`, and `skills`, but all three return nothing on both endpoints. The limits of the Token Counting API, the Files API, and the Skills API simply aren't reported by this API, so an empty list tells you nothing about what those limits are.

*A model is absent from a group's `models` list.* The list is built from the models that the calling organization can access. A company with two organizations might see a model in a group's list in one and not in the other, so a list captured from one organization shouldn't be reused as the expected value for another.

A monitoring script benefits from reporting these four cases with different messages: "inherited," "not applicable or unset," "not reported by this API," and "not accessible to this organization."